To have each Claude API request show up as an OpenTelemetry span, a Rust application needs two things: a tracer provider that it registers itself, and an optional part of Anthropic's beta Rust SDK that emits spans to that provider. That optional part is a Cargo feature called `opentelemetry-0_33`, spelled with a hyphen after the word and an underscore between the digits. The command `cargo add anthropic --features opentelemetry-0_33` enables it.